Where a Claude Code setting is written can decide whether it takes effect. Starting with Claude Code 2.1.290, one variable cannot be set by a repository's own `.claude/settings.json` or by its `.claude/settings.local.json`. Three other places continue to work for it, namely the shell, user settings and managed settings. The variable in question is `CLAUDE_CODE_DISABLE_ATTACHMENTS`.